A developer maintaining an older sales app plans to swap each of its Zoom permissions for the newer style, one string for one string. Before starting, he checks whether the mapping really is one to one.

It is not always. The OAuth skill of the Zoom plugin, in Anthropic's knowledge-work-plugins repository, compares Classic scopes (the broader permission strings) with Granular scopes (the newer, narrower ones) and shows a single Classic scope matching several Granular ones. `meeting:read` is equivalent to `meeting:read:meeting:user` plus `meeting:read:list_meetings:user`. `meeting:write:admin` is equivalent to `meeting:write:meeting:admin` plus `meeting:write:settings:admin` and more, so that pair is not the full list.

To match what `meeting:read` gave his app, he requests both Granular scopes, including `meeting:read:list_meetings:user`.